# How to check a Zoom scope against the APIs an app will call

The short description of a classic Zoom OAuth scope does not tell a developer which calls it covers. The Zoom plugin for Claude, in anthropics/knowledge-work-plugins, lists the associated APIs of every scope in `skills/oauth/references/classic-scopes.md`, and a check against those lists takes four steps.

1. **Write down the calls.** Suppose an app will retrieve threads, list bookmarks, star a channel and post as a Chatbot.

2. **Read the API list, not only the description.** "Manage account's chat event info" sounds broad, but `chat_event:write:admin` has one API, Star or unstar a channel or contact user, which matches the starring call. The Conference Room Connector (CRC) scope `crc:master` shows the same pattern: it is for viewing and managing a sub account's CRC configuration, and Get participant identifier code is its sole API.

3. **Compare the user and admin versions.** `chat_message:read`, for the current user, gets messages and forwarded messages, retrieves threads, and lists chat messages, chat sessions, reminders, bookmarks and scheduled messages. `chat_message:read:admin` extends to all users' messages with the first five of those APIs, leaving out reminders, bookmarks and scheduled messages. Threads appear in both, while List bookmarks points to `chat_message:read`.

4. **Cover the Chatbot separately.** `imchat:bot` enables a Chatbot in the Zoom Team Chat client, with Send Chatbot messages, Edit a Chatbot message, Delete a Chatbot message and Link Unfurls.

The resulting set is:

```
chat_message:read
chat_event:write:admin
imchat:bot
```